**Choosing an MCP client starter for WebFlux and production**

Production deployments of a Java Spring AI client for the Model Context Protocol (MCP) have a recommended option, one whose Streamable HTTP transport is implemented on WebFlux. Applications based on WebFlux can swap it in for `spring-ai-starter-mcp-client` and keep similar functionality. Published under the groupId `org.springframework.ai`, the artifact is `spring-ai-starter-mcp-client-webflux`.

```xml
<dependency>
    <groupId>org.springframework.ai</groupId>
    <artifactId>spring-ai-starter-mcp-client-webflux</artifactId>
</dependency>
```